**Session events compared with thread events in Claude Managed Agents on Amazon Bedrock**

The Claude Managed Agents beta API for Amazon Bedrock exposes events at two levels: for a session as a whole and for one thread within a session. The paths look alike, with one difference that is easy to miss.

At the session level there are three event operations. Listing and sending share a path and differ by HTTP method, while streaming adds a suffix:

```
GET  /anthropic/v1/sessions/{session_id}/events
POST /anthropic/v1/sessions/{session_id}/events
GET  /anthropic/v1/sessions/{session_id}/events/stream
```

At the thread level, events can be listed and streamed:

```
GET /anthropic/v1/sessions/{session_id}/threads/{thread_id}/events
GET /anthropic/v1/sessions/{session_id}/threads/{thread_id}/stream
```

The two listing paths both finish with `/events`. The streaming paths do not match in the same way. A session's stream ends in `/events/stream`, whereas a thread's stream ends in `/stream` directly after the thread ID, with no `/events` segment before it.

The threads themselves have their own operations. All of a session's threads are listed at the `/threads` path, a single thread is fetched by adding its ID, and a thread is archived with a `POST` to its `/archive` path:

```
GET  /anthropic/v1/sessions/{session_id}/threads
GET  /anthropic/v1/sessions/{session_id}/threads/{thread_id}
POST /anthropic/v1/sessions/{session_id}/threads/{thread_id}/archive
```

One rule applies equally to all four ways of reading events. The result of a built-in tool call may show up as a `user.tool_result` event or as an `agent.tool_result` event. A client that lists or streams events, whether for a session or for a thread, should handle both event types.